**Finding the name and email of a member who requested a connector**

A Claude Enterprise administrator who wants to know which person asked for a connector from the connector directory can get that member's user ID, name and email address. They come as `user_id`, `name` and `email_address` inside an object typed `user_actor`, and that object is the `actor` field of each entry in `data` from the Claude API's List Connector Request Requesters endpoint (`GET /v1/organizations/connector_requests/{directory_connector_id}/requesters`). People who are no longer members do not appear. The call is in beta, needs `anthropic-beta: ce-connectors-2026-09-16`, and does not work for organizations with HIPAA readiness enabled.